# Design note: recording Claude Code failures from Agent SDK services

**Context.** One service uses the Python Claude Agent SDK and another uses the TypeScript SDK. Both need logs that explain why the Claude Code CLI process ended.

**Decision 1: capture stderr through callbacks.** Neither SDK's exit error holds the CLI's complete stderr. In Python, the `ProcessError` line `Error output: Check stderr output for details` is a fixed string, and the exception's `stderr` attribute holds that fixed text as well. The real output arrives through a `stderr` callback in `ClaudeAgentOptions`:

```python
def log_cli_stderr(output):
    log.info("claude stderr: %s", output)

options = ClaudeAgentOptions(stderr=log_cli_stderr)
```

In TypeScript, the exit message ends with the tail of stderr when the CLI wrote any. The full stream needs a `stderr` callback in the query options.

**Decision 2: classify TypeScript exits by message text.** A nonzero exit surfaces as a plain `Error` that rejects the `for await` loop over `query()`'s messages, for example `Claude Code process exited with code 1. stderr: <tail of the CLI's stderr>`. Since no SDK class exists for it, the service wraps the loop in `try`/`catch` and matches on the message. The matcher also recognizes `Claude Code process terminated by signal <name>`, which a process killed by a signal reports in the same form.

**Decision 3: keep what each SDK offers for error results.** An error result is a failure report that the CLI makes before exiting, shown as `Claude Code returned an error result: <the CLI's own error report>`. Python raises it as a `ResultError` (`claude-agent-sdk` 0.2.140 and later), and the service logs its `data` attribute, which carries the full error result. TypeScript rejects the loop with a plain `Error` of the same message shape, so that service logs the message.